**Q: I'm new to this repo. Say my PDF already has proper fields you can type into. How does the research-agent demo's pdf skill have Claude fill it in, start to finish?**

For a PDF with fillable form fields, the FORMS.md guide in the pdf skill of anthropics/claude-agent-sdk-demos gives four stages:

1. Extract the field information into a JSON file with `extract_form_field_info.py`.
2. Convert the pages to PNG images with `convert_pdf_to_images.py` and analyze them to determine what each field is for.
3. Write a `field_values.json` file holding the value to enter in each field.
4. Run `fill_fillable_fields.py`, which produces the filled-in PDF.

All three scripts live under `scripts/` and are run from the directory containing FORMS.md. The guide requires the steps to be done in order.